# Worked Example: Spend Limits for Three Linked Apps

A company uses linked billing, the beta Claude Console feature through which Anthropic bills an organization directly for Claude usage inside third-party apps. It has linked three apps: A, B, and C. Monthly limits, which the Console calls spend caps, are set on the Linked platforms page.

**Setup.** The company sets a default limit of $200, then opens App A's page and sets $500 there.

| App | Limit in effect | Why |
|---|---|---|
| A | $500 | An app's own limit replaces the default |
| B | $200 | Default |
| C | $200 | Default, applied separately |

B and C don't share one $200 pool. The organization's own monthly limit, under Spend limits, also applies, and requests are refused on reaching either limit.

**App A during the month.** At $400, or 80% of the limit, the organization's admins get an email, and a second one follows at 100%. Some organizations don't receive these emails. The request that crosses $500 is still served and running calls finish, so the total can land slightly above $500. After that, App A's requests are refused until the limit is raised or the month resets on the 1st (UTC).

**What counts.** Usage is measured at list price and covers tokens and web searches, so the counted figure may not match the invoice.

**Blocking App C.** A limit of $0 refuses every request from the app and triggers no email.

**Allowed values.** Limits are whole US dollar amounts from $1, or $0. They are optional, except that an app in testing needs $50 or less.